`/phone/settings` and `/phone/policies/{policyType}` are two paths under the Settings tag of the Zoom Phone API, and each accepts GET and PATCH. The first reads and updates phone account settings. The second reads and updates an account policy, with the `policyType` path parameter selecting which type. The partner-built Zoom plugin in anthropics/knowledge-work-plugins lists these operation IDs:

```
GET   /phone/settings                phoneSetting
PATCH /phone/settings                updatePhoneSettings
GET   /phone/policies/{policyType}   GetAccountPolicyDetails
PATCH /phone/policies/{policyType}   updateAccountPolicy
```